**We're moving our Claude desktop agent off a scratch machine. How should the environment be set up, and can the API client live in the same VM?**

Keep the client out. Before a driver for the beta computer toolset in Anthropic's Python or TypeScript SDK touches anything other than a throwaway machine, isolate the desktop it operates. Give each session a dedicated container or VM with minimal privileges. Put no credentials in it, mount nothing from the host, and install just the applications the task requires. The code that calls the Claude API should run outside that container or VM. The SDK doesn't set up any of this isolation, so it falls to your driver and deployment.